**Oversized results from MCP tools**

An MCP tool result has a ceiling of 8 MiB on a self-hosted Claude Managed Agents server. A result beyond that size is refused, and what the model reads in its place is an error. This differs from the handling of custom tool results on the same server, where long text is cut without warning.